A conference-program assistant on the Claude API is deep into a long thread when its developer notices that the committee-editable guidelines file sits in `system`. There are two ways forward, each with a cost.

One keeps `system` and the opening message as last sent and appends each new version as a `tool_use` / `tool_result` pair. The thinking produced since they last changed survives, but the old text stays where Claude reads it as an instruction. If they changed earlier in the conversation, requests also need `"drop_block"`, which requires `adaptive` thinking.

The other moves the text and deletes all earlier `thinking` and `redacted_thinking` blocks. This happens once, between tool rounds, as a recorded strip, so later turns do not resend those blocks.

If the file holds a secret, injected text or personal data that must be deleted, keeping it is not an option: it has to be removed.